**Deciding whether an error ended the session**

Not every error is final in Claude Managed Agents (beta), and the session status tells the two kinds apart. If the failure was temporary, an automatic retry is under way and the status reads `rescheduling`. If the failure could not be recovered from, the session is over and the status reads `terminated`, a value that archived sessions share, so it does not always point to an error.